The debugging demo on Anthropic's coding solutions page (claude.com/solutions/coding) is an illustration of Claude investigating an authentication error. Claude examines `src/services/authService.js`, `src/components/Login.jsx` and `src/store/authSlice.js`, then runs the login flow and detects "401 Unauthorized: Token expired". It reports three root causes: the token refresh mechanism does not handle expired tokens correctly, the refresh token is missing from the request header, and 401 responses get improper error handling. Claude then updates `authService.js` with proper refresh logic, updates the request interceptor for 401 handling, and tests the fix.